**Q: A user swears she never disconnected us on claude.ai, yet her Sign in with Claude refresh returns `invalid_grant`. Is she misremembering?**

Not necessarily. In Sign in with Claude (beta), an expired refresh token or a replaced one gets the same `invalid_grant` error as a connection ended by unlinking, so the code alone doesn't prove she unlinked your app. Clicking **Log out of all devices** on claude.ai can cause it too.

Replacement is worth checking. If she signed in again and approved offline access, her sign-in connection kept its ID, but that sign-in ended the earlier tokens. An app still sending the old refresh token would see this error, which is why you should store only the newest one. Whatever the cause, treat her as signed out and have her sign in again with offline access.